**`permission_policy` under `tools.memory_toolset_20261030.default_config`**

`tools.memory_toolset_20261030.default_config.permission_policy` is the default permission policy for the memory tools of an `anthropic_beta_bedrock_agent`, the Anthropic Terraform provider's resource for a Managed Agents agent on Amazon Bedrock. It controls whether tool calls are auto-approved or require confirmation. The policy has three optional nested attributes: `always_allow`, `always_ask` and `auto`. None of the three defines any fields.

```terraform
tools = [{
  memory_toolset_20261030 = {
    default_config = {
      permission_policy = { always_ask = {} }
    }
  }
}]
```